When a podcast network ends its contract with a transcript vendor, its show-notes agent must lose access to that vendor's MCP server. The agent gets tokens through workload authorization grants (beta) in self-hosted Claude Managed Agents. The team leaves the `wag` credential and vault in place and takes four steps:

1. Remove the MCP server's entries and toolsets from the agent and from each subagent that any of its versions lists. New calls fail, though a running call can finish.
2. Have the authorization server refuse the agent and those subagents, and revoke their tokens.
3. Restart the servers. Until all have restarted, a held token works again if the entry returns.
4. Revoke any other vault credential for that MCP server where it was issued.

These steps stop the agent only. Its author can still use other allowed agents.